**Registering a runner and creating a session take different credentials**

Two actions in a CI test of a Claude Code self-hosted environment (Team and Enterprise plans, public beta) are authorized separately. Creating a session through `claude -p ... --environment` requires an OAuth token from a claude.ai sign-in. Joining a runner to the environment uses another credential, and offering that one for session dispatch won't work, since it grants registration only. That runner-only credential is the environment secret, which the runner receives as `SELF_HOSTED_RUNNER_ENVIRONMENT_SECRET`.